A developer writing a custom Model Context Protocol (MCP) client for an unattended test runner has token requests working. He still needs the client to tell the server which kind of authentication it supports.

An MCP client that uses the OAuth Client Credentials extension, the add-on for authenticating programs without a user, must declare support in its per-request capabilities. The declaration sits in `params._meta` of the JSON-RPC request:

```jsonc
{
  "jsonrpc": "2.0",
  "id": 1,
  "method": "...",
  "params": {
    // Other fields...
    "_meta": {
      // Other fields...
      "io.modelcontextprotocol/clientCapabilities": {
        "extensions": {
          "io.modelcontextprotocol/oauth-client-credentials": {},
        },
      },
    },
  },
}
```

The key `io.modelcontextprotocol/clientCapabilities` holds an `extensions` object. Inside it, the extension's identifier, `io.modelcontextprotocol/oauth-client-credentials`, maps to an empty object. Declaring support is one of four client duties, alongside obtaining a token, sending it and refreshing it.